**Which key can list compliance review notices**

Before writing a script that fetches Anthropic's compliance review notices, check the credential it will use. The request goes to `GET /v1/compliance/review/notices`, the List Review Notices endpoint of the Claude API's beta Compliance API, and two properties of the key matter: its type and its scope. The endpoint can be called with an Admin API key, and the scope that key carries for this call is `read:compliance_review_cases`.